**If the ip-legal portfolio skill has no built-in rules for a country, I'd have to re-explain the rules for every asset there, wouldn't I?**

You wouldn't. The portfolio skill in Anthropic's claude-for-legal repository stores your answers under `custom_rules:` in the register and applies them to future assets in that jurisdiction. Its custom rules capture asks four questions:

1. Which maintenance events apply, such as renewal every N years, annual annuities or declarations of use?
2. What triggers the due date: filing date, registration date, grant date, national phase entry or another anniversary?
3. Is there a grace period, and at what cost?
4. Is a foreign associate or local agent managing it?